**Choosing where AWS routes a Claude request**

To control where AWS routes a Claude request on Amazon Bedrock through cross-region inference (CRIS), put a prefix in front of the base model ID and join the two with a period. The choices are `global`, `us`, `eu`, `jp` and `au`, subject to what the model supports. For Claude Opus 5.6, `global` plus `anthropic.claude-opus-5-6` appears in the `bedrock-runtime` request URL like this:

```text
https://bedrock-runtime.us-west-2.amazonaws.com/model/global.anthropic.claude-opus-5-6/invoke
```

The combined string is called the inference profile ID.